Before each request, a podcast-production assistant swaps old episode titles in the chat history for the final ones, so that the transcript reads cleanly. The team is about to try a different Claude model and wonders whether rewriting history like this is safe.

The relevant mechanism in the Claude API is preserved thinking's prefix checks, which apply to edits of earlier turns in a conversation. What a failed check does is described per model, so behavior seen on the current model shouldn't be assumed for the new one.

The developer has three things to look up at `https://platform.claude.com/docs/en/build-with-claude/preserved-thinking/prefix-checks.md`. The first is which edits are checked, to see whether the title swap is among them. The second is which models run the checks and what failure does on each. The third is how to handle both outcomes, which the assistant's code should cover before the switch.